After creating an `application` user profile on Claude Platform, a developer needs someone at Anthropic to ask for Enterprise Frontier Safeguards (EFS) approval so that the profile can cover the whole application. The same goes for checking on an approval that's pending. Whom to approach depends on the organization. With an Anthropic account team, ask that team. Without one, get in touch with the Anthropic sales team through https://claude.com/contact-sales.